Each quarter, a community garden's treasurer saves a PDF report to a shared folder, and a small Rust program should let members ask Claude about it. The volunteer developer isn't sure how to get the file from disk into a conversation.

The Anthropic Rust SDK (beta) does it in three steps: describe the upload, send it, then refer to the file by its ID.

```rust
let upload = Upload::from_path("report.pdf")
    .await?
    .content_type("application/pdf");
let file = client.files().upload(upload).await?;
let document = DocumentBlockParam::from_file_id(&file.id);
```

The resulting `document` goes into a message. `from_path()` is awaited before `content_type()` is set.

If the content is already in memory, only the first step changes. `from_bytes()` takes the content and a file name:

```rust
let upload = Upload::from_bytes("Crabs walk sideways.", "notes.txt").content_type("text/plain");
```